**I set up self-hosted Claude Managed Agents from the quickstart with the mock login. Which file gets the SMTP settings?**

Edit `compose.config.oidc.yaml`. When you use the quickstart's mock sign-in provider, that file is the settings file for your self-hosted Claude Managed Agents server, so the email settings go in it:

```yaml
mail:
  host: smtp.example.com
  from: cma-server@example.com
  recipients:
    - alerts@example.com
  username: mailer
```

Set `console.url` in the same file so that alert emails link to your console. Should the file already contain a `console` section, add `url` to it, because the server doesn't start with two `console` sections. The SMTP password is set separately, as `CMA_MAIL__PASSWORD` in the server's environment.